**The redirect URI rule and invoiced billing**

The rule for redirect URIs in Linked billing (Claude Platform OAuth, beta) ties publishing to domains: redirect URIs that aren't local normally belong on the homepage's domain, unless domains the organization has already proven cover the homepage and all of them. That rule doesn't apply when the app's organization has invoiced billing, meaning Anthropic invoices it for API usage and it buys no prepaid credits.